Pooled budget priority is a Claude Enterprise setting that lets admins choose a custom order for drawing on pooled budgets, which are shared monthly amounts given to whole groups. It matters for members who belong to more than one pooled group. When no custom order has been set, such a member's usage comes out of the largest pool first.